A genealogy assistant on Claude Haiku 5.5 lets the API condense old conversation when a family-history chat grows long. Its developer assumed that a condensing turn is billed on the short history that comes out of it, yet those turns cost more than predicted.

The feature is compaction at a token threshold on the Messages API. It produces a summary of earlier turns and a reply, and each is priced by the size of its own prompt. The summary is written from the large prompt that hit the trigger, and Claude Haiku 5.5 charges long context prices above 100,000 prompt tokens.

In Anthropic's October 21, 2026 test on Claude Haiku 5.5, the default 150,000-token trigger put all 3 summaries per session, plus 15 of 45 replies, on prompts over 100,000 tokens. The developer should budget the summary and the reply as two separately priced items.